**`2026-10-21` from Java: minimum SDK release?**

*Need Claude API version `2026-10-21`. Which `anthropic-java` version do I have to be on at least?*

Version 3.0.0. That release of the Anthropic Java SDK was the first to send its requests with Claude API version `2026-10-21`, so anything earlier uses an older API version. The SDK picks the API version that was current when its major version came out, which means the 3.x line is the one to install. In Gradle, for example:

```kotlin
implementation("com.anthropic:anthropic-java:3.27.0")
```

Anthropic's guide "Migrating to API version 2026-10-21" walks through the upgrade if you're coming from an earlier major version.